Rafael looks after Claude Code for a consultancy and has two complaints in his queue. One team says the preselected entry in the model menu may land outside the approved list. Another says work stalls when their usual model is too busy to answer.

For the first, he uses `enforceAvailableModels`. The approved list is the `availableModels` allowlist, and this key keeps the Default choice in `/model` inside it. For the second, he uses `fallbackModel`, which names backup models for when the primary model is overloaded. Both keys can go in any Claude Code settings file: user (`~/.claude/settings.json`), project (`.claude/settings.json`), local (`.claude/settings.local.json`), or managed, meaning the settings the organization deploys. Rafael chooses the managed settings, since he already maintains those.